**Guaranteeing that the cheap worker gets every delegated task**

If a Claude Managed Agents (beta) team depends on an expensive orchestrator planning and a cheap worker executing, listing the worker is not enough. The `multiagent_20261001` type leaves two other routes open by default, inline agents and workflow runs, and either one lets work reach an agent you did not list. Closing only one still breaks the guarantee. Close both in the `multiagent` block, shown here as Python SDK dictionary entries:

```python
# inside multiagent["subagents"]
"inline_agents": {"type": "disabled"},

# at the top level of multiagent
"workflows": {"type": "disabled"},
```

The settings are named `subagents.inline_agents` and `workflows`.